Kwame is weighing a price increase at his photography studio and has a supplier contract waiting for a signature. Having started to use Claude for his paperwork, he wonders how much of the deciding he can hand over too.

The Claude for Small Business plugin draws the line at preparation. Claude prepares the work and shows what it found, while the calls that matter (what to charge, what to sign, what to send the accountant) belong to Kwame and the professionals he works with. The workflows follow this pattern. With /close-month, Claude prepares a reconciliation and he and his accountant decide what changes in the books. With /plan-payroll, Claude builds a 30-day cash forecast and Kwame decides whether to chase overdue invoices.